A consultancy builds Ruby services for two clients. One client reaches Claude through Microsoft's cloud, and the other uses AWS. Kwame, the lead developer, has been weighing hand-written HTTP calls for the first project, and on the second he wants to hook his own code into the client's requests.

The Anthropic Ruby SDK covers both needs, in different releases. Version 2.5.0, released on 2026-11-04, added a Microsoft Foundry client, so the first project can use the SDK instead of raw HTTP. Version 2.7.0, released on 2026-11-09, made the AWS and Bedrock Mantle clients accept `middleware:`, so the second project can pass its middleware to either client through that option.

If Kwame wants one gem version for both codebases, he should pin 2.7.0 or later, because that includes the Foundry client and the `middleware:` option on the AWS and Bedrock Mantle clients.